Ingrid, a systems administrator at an engineering firm, has a terminal open and an Anthropic API key in an environment variable. She needs a quick look at the key configs her organization has set up and does not want to write a program for a one-time check.

A single curl command against the Claude API does the job. The List External Keys endpoint answers `GET` requests at `/v1/organizations/external_keys`, and the request authenticates with a bearer token in the `Authorization` header:

```bash
curl https://api.anthropic.com/v1/organizations/external_keys \
    -H 'anthropic-version: 2026-10-21' \
    -H "Authorization: Bearer $ANTHROPIC_API_KEY"
```

The double quotes around the second header let the shell substitute her key for `$ANTHROPIC_API_KEY`. The response lists her organization's external key configs newest first, 20 per page by default. Claude Platform on AWS and Google Cloud (Anthropic managed) use different hosts and credentials.